**Why can an LLM call Semgrep's scanner as a tool?**

Anthropic's case study on Semgrep credits three properties of Semgrep's core SAST engine, the code analysis engine that Semgrep uses to find security issues: it is fast, it is transparent, and it is source-based. Given those qualities, the case study says, a Model Context Protocol (MCP) server makes it possible for large language models to call Semgrep dynamically as a tool. Semgrep's open-source MCP tool puts this to use by letting AI assistants like Claude scan their generated code for vulnerabilities before they deliver it.